A pharmacology researcher has one set of genes and several questions about it. Which pathways are they tied to? Which diseases, which tissues, which drugs? Checking one reference collection after another would mean repeating the same analysis many times.

Enrichr MCP Server, a plugin in the Claude marketplace made by Tianqi Tang, lists a feature for this case, called Multi-Library Enrichment Analysis. It queries multiple Enrichr libraries simultaneously, where a library is a collection of gene sets. A second listed feature, Comprehensive Library Support, describes the range: access to hundreds of gene set libraries, including GO, pathways, diseases, tissues and drugs. Those categories cover each of the researcher's questions, so he can have several libraries queried at the same time. The analysis goes through the Enrichr API, and only results with adjusted p < 0.05 are returned.